The founder of a small logistics software company wants a quarterly report that says whether his team hit its targets. The trouble is that the targets were never entered in the CRM. They sit in a planning document that he wrote in September, while HubSpot holds only the deals.

Claude.ai lets him supply both. When Claude builds a sales report from CRM data, the user can add context that the CRM doesn't capture, and Claude uses it to tailor the analysis to the business. A quarterly sales goals document is a typical example.

He keeps the HubSpot connector enabled so that Claude pulls the current numbers, uploads his Q4 Sales Goals file to the conversation, and asks for the October through December report with those goals in mind. Claude then works from the live metrics and the uploaded goals together.